# Design Note: Operator Controls for Multiagent Sessions in Claude Managed Agents

This note records the design of an operator console for multiagent sessions in Claude Managed Agents (beta). These sessions have a primary thread and additional threads, and they may have a budget that caps list cost.

**Two stop controls.** The console offers "stop this thread" and "stop all threads." Both send `user.interrupt`. The first includes `session_thread_id`, which confines the interrupt to one thread. The second leaves the field out, which interrupts the primary and every other thread that is not archived. Leaving it out never means "primary only."

**Finding interrupts in the timeline.** The timeline view displays `processed_at` and neighboring event IDs for each interrupt, because the current implementation may give interrupt events an empty ID. Interrupts sent at the budget cap have no row, as the platform never persists them.

**Approval prompts stay active during a partial pause.** One thread may be waiting on a tool ask, meaning a call that needs a `user.tool_confirmation` or a tool result, while a different thread is paused at the cap. The session-level `stop_reason` in that situation is `requires_action` rather than `budget_reached`. The console keeps the prompt enabled and submits the answer normally, since settling the ask does not cause a model request.

**Dynamic workflow runs.** Each run that the budget pauses gets `workflow_run.status_idle` and later `workflow_run.status_running` on resuming, and the console uses that pair for its run indicator. It does not mark runs as ended when an operator interrupts at the cap. The budget has already paused those runs, and the interrupt ends none of them.